**Architecture review: a proposal to hand-build a weekly research agent**

*Proposal under review:* write a custom agent loop on the Messages API, add a sandbox and tool runner, and trigger it weekly with a homemade scheduler. Runs are asynchronous and last about ninety minutes.

**Comment 1: the choice of product.** The Messages API offers direct access for prompting the model, and its strength is custom loops with fine-grained control. The proposal does not describe any need for that control. Anthropic's other option, Claude Managed Agents (beta), is a pre-built and configurable harness in managed infrastructure, best suited to asynchronous, long-running work like this.

**Comment 2: the optimization backlog.** The plan lists prompt caching and compaction as later work. Both are built into the Managed Agents harness, along with other performance optimizations for efficient, high-quality output.

**Comment 3: the scheduler.** Recurring runs are already available in Managed Agents. Scheduled deployments start agent runs according to a cron schedule, which covers the weekly trigger.

**Comment 4: progress reporting.** The plan includes a custom message channel. Managed Agents uses events for this purpose: user turns, tool results and status updates exchanged between the application and the agent. The application sends its request as an event, and Claude handles the tool calls itself while results stream back through server-sent events (SSE).

**Comment 5: mid-run corrections.** The team wants analysts to adjust a run in progress. In Managed Agents, extra user events steer an agent that is already working, and an interrupt lets it change course.

*Recommendation:* prototype on Claude Managed Agents, and return to the Messages API if the team finds that it needs to control the loop directly.